Companies that are new to the Claude Team plan can get a year of it free, with as many as five Premium seats, through Anthropic's program for founders who build on Claude. This benefit was described in Anthropic's announcement of October 6, 2026, and it is part of membership in the program named Claude Startups.